Tomás writes software for a veterinary clinic chain. His agent reads files and runs scripts well, but three things are out of its reach: the appointments database, a dosage calculation that exists only in his own code, and a monthly reporting routine he keeps pasting into the prompt.

The Claude Agent SDK offers three ways to go beyond its built-in tools, and each matches one of his gaps. External services such as databases, browsers and APIs connect through MCP servers, so the appointments database belongs there. Logic of his own becomes a custom tool, defined with a custom tool handler, which suits the dosage calculation. Reusable workflows are loaded as project skills via setting sources, which replaces the pasted reporting routine. These additions extend the built-in set of tools such as `Read`, `Grep` and `Bash`, and the agent keeps those as well.